`detect-breaking-changes` is a CI job described in the `CLAUDE.md` of `anthropic-sdk-typescript`. Where CI runs it, the job checks the generated tests from a base against the contributor's branch. That base is the `breaking-change-baseline` tag if the repository has one and `main` otherwise; with neither, the job skips. Where the repository also keeps a separate branch for the next release, a branch with its own commits uses the commit where it left that branch. If one of the branch's own commits has a `breaking-change-baseline-<name>` tag, that commit becomes the base.